**Q: An agent session stalled somewhere and I'd rather not read raw events myself. Can Claude Code dig into it?**

It can, provided the `ant` CLI is installed and authenticated. Give Claude Code a plain request such as "Pull the events for session `session_01...` and tell me where the agent got stuck." Claude Code runs the `ant` commands, parses their structured output and uses the results to answer you, with no custom integration code required. The same setup handles other work on Claude API resources. You can ask it to list your recent agent sessions and summarize which ones errored, or to upload every PDF in `./reports` to the Files API and print the resulting IDs.